**Q: My Claude agent reads a file, works for a while, and then writes to it. What if the file changed in between? Can the harness catch that?**

It can, if writing goes through a dedicated tool. Anthropic's April 2, 2026 article on agent harness design notes that write tools such as an edit tool can include a staleness check, so that Claude doesn't overwrite a file that has changed since it was last read. This is one benefit of promoting an action to its own tool: the harness, which handles Claude's tool calls, gets a hook specific to that action. A bash tool gives it only a command string, shaped the same for every action.